A graduate student named Tomás runs data-processing scripts with Claude Code on a lab workstation running Linux. His colleague on macOS restricted Claude's shell commands with a single slash command, and Tomás expects to copy that step and be done.

The feature is Bash sandboxing, which uses operating-system limits to restrict where Claude's shell commands write files and which websites they reach. On Linux and WSL2 there is an extra prerequisite, so the order for Tomás is:

1. Install the two required packages. The "Set up Bash sandboxing" guide in the Claude Code docs walks through this step.
2. Run `/sandbox` in Claude Code and choose a sandbox mode.

A Windows user has to run Claude Code in WSL2 to use Bash sandboxing, and so needs the same two packages. The sandbox is not a security boundary, and commands can still read most files, including many credentials.